An expiry set with `ExpiresInSeconds` controls how long a Claude Files API file stays usable: once the time passes, a message that references the file fails. It carries no guarantee of deletion. The property belongs to `FileUploadParams` in the Anthropic C# SDK (12.41.0 or later, no beta header). A developer who intends to rely on it for data handling should first read the File expiration section at `https://platform.claude.com/docs/en/build-with-claude/files.md`.